The tide and berth lookup tools at a marina management startup have always been served over plain `http://`, since only other back-end jobs called them. A developer now wants an agent to use them and asks whether the old address will do.

It won't, unless the host is a loopback address. In self-hosted Claude Managed Agents, tools from other systems come through a Model Context Protocol (MCP) server, whose URL is added to the agent with the MCP connector. That URL must use HTTPS, and a loopback host is the single exception. The marina's tools run on a separate machine with its own hostname, so the developer needs to serve them over HTTPS and give the agent an `https://` URL. The host also has to be in `mcp.allowed_hostnames`, with the change applied, before the agent is saved.